A study-guide generator has long handled interrupted web searches by resending the partial answer. After the team turns on a beta option in its requests, the same resume code starts returning 400 errors.

If that option is Resumable Messages, a beta feature of the Claude API, the way to continue changes. The API might pause its server-side loop for tools such as web search on a long turn and return `stop_reason: "pause_turn"`. When the request enables Resumable Messages, that paused response is continued with its resumption token. A continuation request that enables Resumable Messages and carries no token can return a 400 error.

The generator's resume code should therefore keep the resumption token of each paused response and use it for the continuation. The token requirement applies to requests that enable the beta.